The headline number of an eval-driven cost-reduction search for a Claude-powered app belongs to the pre-registered confirm, the fresh runs of the winning model tier and effort level. It does not come from the selection round, where that winner was picked. A measured frontier-hard migration shows the stakes: selection gave 11 of 20, while the confirm gave 11, 6 and 11 on the identical configuration and failed its stability clause. The confirm's result had to lead the report.